To constrain what Claude passes to a note-saving tool, Python code can require a text body and an author, limit priority to the range 1 through 5 with a default of 3, keep notes non-public by default, and leave tags optional. The author needs a name and an email typed as `EmailStr`. The Claude Cookbook's Pydantic tool use recipe of April 12, 2024 encodes these rules as `Note` and `Author`, and reports the outcome with `SaveNoteResponse`.

```python
from pydantic import BaseModel, EmailStr, Field

class Author(BaseModel):
    name: str
    email: EmailStr

class Note(BaseModel):
    note: str
    author: Author
    tags: list[str] | None = None
    priority: int = Field(ge=1, le=5, default=3)
    is_public: bool = False

class SaveNoteResponse(BaseModel):
    success: bool
    message: str
```